With the Bronto connector, Claude can take the query that exposed a problem and turn it into a monitor in Bronto, so that the same problem is caught automatically next time. Claude can create two kinds of monitor, threshold monitors and no-data monitors, and each can carry an optional AI investigation prompt. Monitors are always created muted, which means nothing pages anyone until the user has reviewed the monitor in Bronto.